**I'm new to this. Why would I add the Mastercard Developers plugin when my AI assistant already learned about APIs during training?**

The reason given in the plugin's Claude marketplace listing is that training data can be stale, meaning out of date. Mastercard Developers connects the assistant to Mastercard's developer platform, and the listing says that it gives AI agents live access to Mastercard's full API catalog. In the listing's words, "Agents can discover services, retrieve integration guides, and generate accurate code without relying on stale training data." The tools line up with the first two tasks: `get-services-list` for discovering services, and integration guide tools such as `get-oauth20-integration-guide` for retrieving guides. The statement about accurate code is the listing's own claim.